# Behavior Specification: Outputs of a Claude Ticket Classifier for Different Responses

This specification describes Anthropic's Python function `classify_support_request(ticket_contents)`. It assembles a prompt, sends it to Claude, halts with an error on a refusal, applies regular expressions, and finishes with `return summary, intent`. The intent is the category label for the ticket. The parsing code under specification is:

```python
summary_and_intent = next(
    (block.text for block in message.content if block.type == "text"), ""
)
summary_match = re.search(
    r"<summary>(.*?)</summary>", summary_and_intent, re.DOTALL
)
summary = summary_match.group(1).strip() if summary_match else ""
intent_match = re.search(r"<intent>(.*?)</intent>", summary_and_intent, re.DOTALL)
intent = intent_match.group(1).strip() if intent_match else ""
```

| Response from Claude | Result |
|---|---|
| A text block has both tags. | Both values are returned, trimmed. |
| A block of another type precedes the text block. | The first `text` block is selected and parsed. |
| No block has type `text`. | The parsed string is empty, so both values are `""`. |
| The summary tag is missing. | `summary` is `""` and `intent` is still extracted. |
| The intent tag is missing. | `intent` is `""` and no error occurs. |
| Claude declined the request. | The function stops with an error before parsing. |

The evaluation variant reuses this parsing and grades it against `actual_intent`, the label from a test case:

```python
correct = actual_intent.strip() == intent.strip()
```

Suppose the test label is `Order Tracking`. An extracted intent of `Order Tracking` scores `True`, even if the label was stored with a trailing space. An intent of `Refund/Exchange` scores `False`, and so does the empty string left by a missing tag. An empty summary beside the right intent still scores `True`, since the comparison never looks at the summary.